**Is the Claude for commerce shopping agent text-only? And is it any use after the sale?**

No to the first, yes to the second. In the open-source Claude for commerce blueprint, the shopping agent displays products, comparisons, plans, order status, and the cart as UI components that render within the conversation.

After a purchase, it handles questions about orders, delivery, returns, and policies. Those answers are drawn from your own order and policy systems, which the agent reaches through the backend interface you implement.

Memory is included as well. When a customer asks the agent to remember something, it keeps that and applies it in later sessions, so the customer does not need to repeat it on the next visit.